If a Claude scheduled task has been changing your Google Calendar without asking, one possible cause is an earlier choice of **Allow for all scheduled runs**, which permits later runs to use the approved tool with no prompt. Reversing it takes two changes inside the task: switch it to **Manual** and clear whatever approvals appear under **Always allowed**. Because the approval mode is set per scheduled task, check every task that uses the Google Calendar connector.